Claude Code's sandbox turned several commands into read-only failures in version 2.1.323. On macOS and Linux, these worktree commands now fail:

```
git worktree add
git worktree move
git worktree remove
```

Commits fail the same way in a worktree that the session wasn't started in or given, even one inside the project. Inside the Bash sandbox, `glab config set` without `--global` or `--host` also fails read-only, as does `glab config edit --local`. The changelog says to run those `glab` commands outside the sandbox.